A verification skill in Claude Code applies a specific meaning of "done." A change is done when the gates, that is, the checks such as running the test suite, have been run and observed, and their results have been stated explicitly. Reading the diff and concluding that the code looks right does not meet that standard on its own.